**Worked example: from proposal to one-pager in Claude Design**

Suppose a salesperson has a written proposal in a DOCX file and wants a single page to send to a prospect. Turning a proposal into an on-brand one-pager is one of the uses Anthropic names for Claude Design, its product in which a person describes a visual, Claude builds a first version, and the person refines it.

She begins by importing the proposal. DOCX is a supported import, along with PPTX files, XLSX files, and a codebase. After she describes the page she wants, Claude produces a first version for her to react to, and she refines it.

Her finished page is an artifact, and every artifact gets a share link that is private by default. She can share that link when ready, or export the page to PDF, PPTX (PowerPoint), or HTML. Handing the work off to Claude Code or sending it to another app are further options.

If she wants a flyer or social post on the same concept, Adobe says that work started in Claude can be finished in Adobe Express by using the Adobe for creativity connector. Adobe also says a marketer can turn a Claude Design idea into a personalized, on-brand website or email campaign with Adobe Experience Manager and Adobe Journey Optimizer.

The work draws on her plan's usage limits, because artifacts made with Claude Design, Claude Slides, and Claude Docs count like other work with Claude. A full design or deck takes more of the limit than a typical message.